A freight broker has Claude Sonnet 5.5 fill in shipping forms in an old desktop program. The job runs fine on Amazon Bedrock, yet the same tool declaration, `computer_20251124`, fails once it is sent to the first-party Claude API.

Computer use has several tool versions, and acceptance varies by model and platform:

- Claude Opus 5.5 and Claude Sonnet 5.5 accept only `computer_toolset_20260801` on the Claude API and Google Cloud, while Amazon Bedrock still takes `computer_20251124` for them.
- Claude Sonnet 5.5 rejects `computer_20250124` on every platform.
- Claude Fable 5.2 and Claude Mythos 5.2 reject `computer_20251124` everywhere except Amazon Bedrock and reject `computer_20250124` everywhere. They take the toolset wherever computer use is offered.

The broker's Bedrock setup worked because of that Bedrock allowance. On the Claude API, the declaration must change to `computer_toolset_20260801`, which is generally available and needs no beta header.